**Got a 503 while revoking a customer's connections through Claude Platform OAuth. Does it roll back, and can I just replay the identical request?**

Nothing rolls back, and the replay needs one change. A `503` from the revocation endpoint of Claude Platform OAuth (beta) means the request stopped before finishing, and whatever it had ended remains ended. Retry with backoff, keeping the same parameters but supplying a new client assertion, the JWT your identity provider signs to authenticate your app.

The retry completes the remaining work. Its response reports only what the retry itself ended:

```json
{
  "revoked_connection_ids": ["ocon_01HV9Z"]
}
```

Connections ended by the failed request are missing from `revoked_connection_ids`, so don't treat that list as the full result of both calls.